**I sign in to AWS with SSO every morning. Will the `claude-security` command pick that up on Linux?**

AWS SSO isn't one of the sign-ins that work in the sandbox used by the Claude Security plugin's `claude-security` shell command. The sandbox works with these:

* Your Claude Code login
* Your active `gcloud` account
* Your provider's access key, API key, or token, taken from environment variables

Other cloud provider sign-ins aren't supported there, including an AWS profile, AWS SSO, `az login`, and Application Default Credentials. If you use one of those on Linux, run the scan inside a Claude Code session instead. A session scan needs no separate API key or provider setting, because the plugin makes no model calls of its own.